### Older user profiles beta values in Anthropic PHP SDK 1.18.0

`user-profiles-2026-08-18` and `user-profiles-2026-09-04` are older beta values for user profiles. As of version 1.18.0 of the Anthropic PHP SDK, released on 2026-12-07, passing either one to the beta user profiles resource returned that older format. The SDK's types did not describe it. In that release the resource had moved to the fields of the generally available resource plus `policy_attestations`, and it no longer sent a beta value by default.